**Q: Checking my reading: `srt-proxy` generally sends credentials as bearer tokens, and I have to opt in per class to get Basic auth?**

That reading is correct, with one exception to remember. In `srt-proxy`, the standalone HTTP proxy of Anthropic's Sandbox Runtime, credentials are grouped into named classes. The flag `--basic-credential-class <names...>` lists the classes that the proxy sends as HTTP Basic, and the values for those classes are the base64 of `user:password`.

Every class that you leave off the list goes as a bearer token. The exception is the `github` class when the request is to `github.com`, which falls outside that bearer-token rule.